**Same download call, two files, one 400. Why?**

*In Python, this works for a chart that Claude made with the code execution tool, but fails for the CSV I uploaded:*

```python
file_content = client.files.download(file_id)

file_content.write_to_file("downloaded_file.txt")
```

The difference is where each file came from. The Claude Files API lets you download only files created by skills or the code execution tool, and their metadata shows `"downloadable": true`. Anything you upload yourself is marked `"downloadable": false`, and a download attempt on it returns a 400 error. Your CSV can still be referenced by `file_id` in Messages requests, but you cannot retrieve its content, so keep your own copy. Checking the `downloadable` field first tells you whether the call can succeed.